The Claude Console's API key expiration feature left existing keys as they were. Keys that users already had when expiration dates were introduced did not change. An expiration, whether a preset, a custom duration, or Never, is something a user chooses while creating an API key or an Admin API key in the Console.